**I already know the IDs of about 30 Workspaces and want only those from the Claude API. Can the list endpoint narrow it down, and will I always get back every ID I send?**

Yes to the first part, and not necessarily to the second. List Workspaces (`GET /v1/organizations/workspaces`) takes an optional `ids[]` query parameter, an array of strings that restricts the results to Workspaces with those IDs. It accepts at most 100 IDs, so 30 fits.

You may receive fewer Workspaces than you named. `include_archived` and `include_default` still apply, and both default to false, so an archived Workspace or the organization's default Workspace appears only when the matching parameter is true. IDs of Workspaces that the caller can't list are left out. The page size, `limit`, also defaults to 20, so raise it or page forward.